**Q: Which scripts does the applying-brand-guidelines SKILL.md in claude-cookbooks mention, and what does each do?**

It lists two, under its Scripts heading:

```markdown
- `apply_brand.py`: Automatically applies brand formatting to documents
- `validate_brand.py`: Checks documents for brand compliance
```

The first, `apply_brand.py`, does the formatting, while `validate_brand.py` checks whether a document complies with the brand. In this example custom skill from the anthropics/claude-cookbooks repository, the brand is the made-up Acme Corporation, whose colors, fonts, layouts and messaging rules make up the rest of the SKILL.md file. Skills are packages of instructions, executable code and resources for Claude, and these two Python scripts are the code that this skill's instructions name.